**Our case was just transferred to another court. Do the privilege calls from our earlier /privilege-log-review run still hold?**

They may not. The privilege-log-review skill in Anthropic's claude-for-legal litigation-legal plugin applies the rules of whichever forum is specified in your config. It warns that privilege scope (both attorney-client and work product), waiver doctrine and log-form requirements vary materially across federal circuits and state courts. A transferred case is one of four situations where it says the calls may not transfer; the others are a different forum, multi-jurisdictional production and a choice-of-law question on privilege. In any of these, the skill says to re-run the review against the controlling forum.